**We have lots of RBAC Groups and I only see 20 installation settings for our Plugin. How do I get the rest?**

Twenty is the default page size of List Plugin Installation Settings in the Plugins API for Claude Enterprise organizations. The `limit` query parameter sets items per page and ranges from 1 to 100. Each response holds `data`, an array of installation settings, and `next_page`, a string or null. When `next_page` holds a token, send it as the `page` query parameter (maximum length 2048) to fetch the next page:

```bash
curl "https://api.anthropic.com/v1/organizations/plugins/$PLUGIN_ID/installation_settings?limit=100&page=page_MjAyNi0wOS0xNlQxNDowNTowOVo" \
    -H 'anthropic-version: 2026-10-21' \
    -H "Authorization: Bearer $ANTHROPIC_API_KEY"
```

Replace the token with the one from your own previous response.